Is the current Microsoft Foundry deployment hosted on Azure? For a deployment of Claude Opus 4.8, 5 or 5.5, or of Claude Sonnet 5, 5.5 or 5.6, a yes means that prompts will be processed somewhere else after migration, since Anthropic is the only host for Claude Opus 5.6 on Foundry. To migrate, create a Claude Opus 5.6 deployment and put that deployment's name in the model ID of each request.